**Q: Is there an enterprise plan or a bigger spend commitment that unlocks Claude Mythos 5.2?**

Verification is what opens access. Claude Mythos 5.2 is available only to organizations verified through one of Anthropic's verification programs, and the Cyber Verification Program is one example. To request access, find the program that covers your use case and apply to it.

Before you apply, note what the model is. Claude Mythos 5.2 is the same model as Claude Fable 5.2, offered to verified organizations. The specifications are identical, and so is the pricing: both have a 1M-token context window and 128K max output, and both cost $8 per million input tokens and $40 per million output tokens.